A regional garden supply chain has put a chat helper on its website, and the marketing lead, Oksana, is unhappy with it. Customers ask about soil and seeds, but the helper also writes cover letters and discusses football when asked. The developer built it on Claude through Amazon Bedrock and sends only the customer's words.

What the helper lacks is a system prompt: instructions given to Claude separately from the user's messages. A system prompt turns general-purpose Claude into a specialized assistant that follows specific guidelines and stays on topic, so it is the tool for controlling a chatbot built for one use case. In Python, the developer passes it to the Bedrock `converse` call:

```python
system_prompt = "You are a garden center advisor. Your job is to answer questions about plants, soil and garden supplies."

response = client.converse(
    modelId=model_id,
    messages=messages,
    system=[{"text": system_prompt}]
)
```